Notices about removed invisible characters in the Claude Code VS Code extension come in two forms with different meanings. A notice that appears when you send a message means nothing was sent, and the cleaned text is back in the prompt box. The message `Removed 3 invisible characters from the pasted text`, which may show another count, means the pasted text went in without those characters.